**How do I know which field names are valid in a YAML body I feed to `ant`?**

*I've moved from flags to heredocs because my agent definitions are nested. Now I'm guessing at key names, and I'd like to stop.*

Look the endpoint up in the Claude API reference. That is where endpoint-specific parameters, request fields and response schemas are documented, and it covers every resource that the `ant` CLI exposes. This matters for stdin bodies in particular: `ant` sends every field of the JSON or YAML document, including nested fields that no flag matches, so a subcommand's flags may not name everything you can send. For `ant beta:agents create` (agents are a beta resource), read the request fields to build the document and the response schema to learn what comes back.